Ingrid runs infrastructure for a research lab with three GitLab groups. She already holds an access token for one of those groups and wonders whether she can skip making a new account for Claude and paste that in.

She can. The token field of Claude Tag's GitLab connector also accepts GitLab group access tokens and project access tokens. Two limits come with them: such a token is scoped to that single group or project, and its activity appears under a GitLab-generated bot name.

The recommended approach is a service account, a GitLab identity created only for Claude, with its own personal access token. One token then covers every group the account is added to, and the lab names the identity shown on comments and issues. Because Ingrid wants Claude in all three groups, she creates the service account.